Exploring a codebase, writing tests and running them, fixing bugs and committing code are all jobs that a developer can hand off without leaving the terminal, while remaining "in control at every step." That is Anthropic's account of Claude Code, given on its page for the on-demand webinar "Claude Code in an Hour: A Developer's Intro", which presents the tool as a way to delegate real coding work.